**Structured outputs or prompt engineering for consistent Claude API responses? Give me the deciding rule.**

Ask whether a schema can describe everything you need. If the output is JSON that has to conform to a schema, use structured outputs, the Claude API feature meant for that case. If a schema is too rigid for what you want back, use prompting techniques: spell out the format in JSON, XML or a custom template, supply examples, or ground the answer in retrieval.

An order record with fixed fields points to structured outputs. A weekly digest in your own house layout points to prompting.

Prefilling the `Assistant` turn, meaning writing the first part of Claude's reply yourself, is also a prompting technique, but Claude 4.6 and later models and Claude Mythos Preview don't support it.